Port 8410 is already taken by a monitoring daemon on the host where a museum's exhibit-guide team runs its agent server. They have just enabled outbound calls for sandboxes and want to know what needs that port and whether it can move.

A self-hosted Claude Managed Agents server that uses the egress gateway has a second listener, which serves only the gateway. Its address is `egress.gateway_listen` (environment variable `CMA_EGRESS__GATEWAY_LISTEN`), and the default is `:8410`. That default listens on every interface.

To free the port, the team sets a different address in the YAML settings file and restarts the server. Sandboxes don't use this listener. They reach the gateway's proxy port at the `host:port` in `egress.gateway_proxy_address`. The listener setting belongs in the file only alongside `egress.gateway_enabled: true`, because the server doesn't start if it is set without that.